Transcripts of Claude Managed Agents sessions stay stored until you remove them, because a session is a stateful resource. The data-handling status of vaults, the beta feature that supplies per-user credentials to those sessions, is "not eligible" for zero data retention, abbreviated ZDR. Only self-hosted Managed Agents under Legacy ZDR fall outside that rule.